Usage of Claude Models on Google Cloud (Anthropic managed) from Claude Desktop on 3P (third-party) is billed to a Claude workspace that the configuration names. An administrator finds that workspace's ID by opening the Claude Console and going to Settings > Workspaces. The ID is then set as a string in the "Claude workspace ID" setting, which dates from Claude Desktop version 19.9903.0. In managed configuration, that setting is the key `inferenceAnthropicGoogleCloudWorkspaceId`.